Runtime Library is a Visual Studio setting located at C/C++ → Code Generation → Runtime Library. For a Zoom Video SDK for Windows project, the Build Errors Guide in the Zoom plugin from Anthropic's knowledge-work-plugins repository assigns it a different value in each build configuration. Debug builds use Multi-threaded Debug DLL (/MDd), and Release builds use Multi-threaded DLL (/MD).